`tool_runner` (Python) and `toolRunner` (TypeScript) are the methods under `client.beta.messages` that create the tool runner in Anthropic's SDKs. The tool runner can run the agentic loop for an agent built on the beta browser toolset or the beta computer toolset. Python takes keyword arguments, and TypeScript takes one object. In both snippets, `client` is an `Anthropic` client and `browser` is a driver, the object that operates the browser.

```python
runner = client.beta.messages.tool_runner(
    model="claude-opus-5-6",
    max_tokens=1024,
    tools=[browser],
    messages=[{"role": "user", "content": "Open example.com and tell me its heading."}],
)
```

```typescript
const runner = client.beta.messages.toolRunner({
  model: "claude-opus-5-6",
  max_tokens: 1024,
  tools: [browser],
  messages: [{ role: "user", content: "Open example.com and tell me its heading." }]
});
```